A client profile and a client policy work together in Keycloak to replace the `typ` check for workload authorization grants from self-hosted Claude Managed Agents. The profile contains a `jwt-claim-enforcer` executor that restricts the claim `platform` to `managed_agents`. The policy applies the profile, and its `identity-provider-alias` condition names the deployment's provider. Requiring `platform` works as a substitute because grants are the only thing that carries it.